**Defensive handling for Claude tool calls in Java: what are the edge cases?**

*Code review flagged my dispatcher for assuming the happy path.*

Two cases are easy to cover when you use class-based tools with the beta types of the Anthropic Java SDK: a tool name your code doesn't recognize, and a parse that yields `null`.

```java
private static Object callTool(BetaToolUseBlock toolUseBlock) {
    if (!"get_weather".equals(toolUseBlock.name())) {
        throw new IllegalArgumentException("Unknown tool: " + toolUseBlock.name());
    }

    GetWeather tool = toolUseBlock.input(GetWeather.class);
    return tool != null ? tool.execute() : new Weather("unknown");
}
```

The first check compares against `get_weather`, the snake-case name the SDK derives from the `GetWeather` class, and puts any unexpected name into the exception message. After that, `input(GetWeather.class)` converts the call's JSON parameters into a `GetWeather` object. If it returns `null`, the method hands back a placeholder `Weather("unknown")` result and never calls `execute()` on a missing object.